Students using a chess-study tool would learn from seeing what the "grandmaster" model tells the tutoring agent, and its developer went looking for a setting to switch that display on.

Claude Managed Agents (beta) ties this to the choice of advisor, the model that the primary thread consults mid-turn. Readability is the advisor model's policy, and it mirrors the result variants of the Messages API advisor tool. A model that returns plaintext there delivers readable text content in a session; one that returns redacted results delivers `[{"type": "redacted"}]`. `claude-opus-4-8` is a plaintext advisor, valid only when the agent's own model is `claude-opus-4-8` or below. Agents on Claude Opus 5 and later, Claude Sonnet 5.5 and later, Claude Fable 5.1 or 5.2, or Claude Mythos 5.1 or 5.2 pair only with redacted advisors. In either variant, the advisor's thinking is never surfaced.